**My understanding is that once memory is on, Claude will remember health details or personal beliefs like anything else I mention. Is that right?**

That is mistaken. Topics such as health or beliefs stay out of Claude's memory unless you turn on a specific setting, named "Include sensitive topics in memory". Having memory on is not enough to bring those subjects in. This matters on the Free, Pro, Max, and Ultra plans in particular, where memory is on by default: sensitive topics are still excluded there until you enable that setting. To check what has been kept, look under Topics in Settings > Your Claude, where everything Claude remembers is listed and any item can be edited or deleted.